**How to compare two long product manuals with Claude Opus 5.6 in Python**

Suppose two versions of a manual together run to 20k+ tokens, and the job is to list what changed in the installation steps. The Anthropic Python SDK code below builds that request in four moves.

First, it sets Claude's role through the `system` parameter of `client.messages.create`. Second, it wraps each manual in a `<document>` tag, with a `<source>` subtag for the file name and a `<document_content>` subtag for the text; other metadata can be added as further subtags. Third, it places the manuals at the top of the user message, above the query, an order that improves performance across all models for inputs this large. Any instructions or examples in the prompt also go below the long material. Fourth, it asks for quotes before the answer.

```python
import anthropic

client = anthropic.Anthropic()

old_manual = open("manual_v1.txt").read()
new_manual = open("manual_v2.txt").read()

prompt = f"""<documents>
  <document index="1">
    <source>manual_v1.txt</source>
    <document_content>
      {old_manual}
    </document_content>
  </document>
  <document index="2">
    <source>manual_v2.txt</source>
    <document_content>
      {new_manual}
    </document_content>
  </document>
</documents>

Find quotes from both manuals that are relevant to installation. Place these in <quotes> tags. Then, based on these quotes, list what changed in the installation steps. Place the list in <info> tags."""

message = client.messages.create(
    model="claude-opus-5-6",
    max_tokens=1024,
    system="You are a technical editor who compares product manuals.",
    messages=[{"role": "user", "content": prompt}],
)

print(message.content)
```

The task begins only after the closing `</documents>` tag. Its quote-first step helps Claude Opus 5.6, like other current Claude models, focus on the installation passages and ignore the rest of each manual. The prompt asks for the extracted passages in `<quotes>` tags and the list built from them in `<info>` tags.